`example-skill` is a skill shipped inside example-plugin, a plugin in Anthropic's GitHub repository anthropics/claude-plugins-official. It is defined in `plugins/example-plugin/skills/example-skill/SKILL.md`, and its frontmatter (the YAML block at the top of the file) gives its version as 1.0.0. The skill is a reference template that demonstrates the structure and format of Claude Code plugin skills, so a plugin author can read it to see how a SKILL.md file is laid out.